**Reading eligibility lists from Go**

Eligibility lists can be read three ways with the Anthropic Go SDK, using beta GET calls under `client.Beta.UserProfiles.EligibilityLists`. For a cursor page of lists (/v1/user_profiles/eligibility_lists, typed `*pagination.PageCursor[anthropic.BetaEligibilityList]`), use `List`. For one list by ID (/v1/user_profiles/eligibility_lists/{eligibility_list_id}, typed `*anthropic.BetaEligibilityList`), use `Get`. For a list's content, found by appending /content to that path and delivered as a plain `*http.Response`, use `Download`.

```go
// params: anthropic.BetaUserProfileEligibilityListListParams
page, err := client.Beta.UserProfiles.EligibilityLists.List(ctx, params)
// getQuery: anthropic.BetaUserProfileEligibilityListGetParams
list, err := client.Beta.UserProfiles.EligibilityLists.Get(ctx, eligibilityListID, getQuery)
// downloadQuery: anthropic.BetaUserProfileEligibilityListDownloadParams
resp, err := client.Beta.UserProfiles.EligibilityLists.Download(ctx, eligibilityListID, downloadQuery)
```